# Design Note: Security in the MCP Contributor Ladder

SEP-2148, the Process proposal created on 2026-01-15 that defines contributor roles for the Model Context Protocol (MCP) project, treats advancement as a security matter. The proposal is Final and records the design as it was accepted.

## Four controls

| Control | How it appears on the ladder |
| - | - |
| Graduated privilege escalation | Advancement is tied to timeline requirements |
| Two-factor authentication | Required for Members |
| Multi-organization sponsorship | Intended to prevent capture |
| Security onboarding | Required for Maintainers |

"Capture" here refers to organizational capture of the contributor base, which SEP-2148 counters by drawing sponsors from different organizations.

## Why time is one of the controls

A minimum waiting period can look bureaucratic, so SEP-2148 gives four reasons for it. First, security risk grows when someone's privileges escalate quickly. Second, trust has to rest on demonstrated behavior, and behavior accumulates over time. Third, patterns in how a person acts become visible only across longer stretches. Fourth, a contributor needs sustained engagement to understand the project deeply. Together these reasons explain why the minimums are described as serving both security and trust-building.

## Compatibility

Adding these controls did not remove anyone's standing. SEP-2148 establishes new processes without modifying the structures already in place, and current MCP contributors retain their existing access and standing.